The Bloomberg Law plugin for Claude, which works with federal and state court dockets, has four matching pairs of tools. Each pair holds one tool with `preview` in its name and one with `execute`:

```
BLAW__docket_preview_alert_creation   BLAW__docket_execute_alert_creation
BLAW__docket_preview_filing_request   BLAW__docket_execute_filing_request
BLAW__docket_preview_track_creation   BLAW__docket_execute_track_creation
BLAW__docket_preview_update_dockets   BLAW__docket_execute_update_dockets
```

Together the pairs account for eight of the 17 tools on the plugin's Claude marketplace listing.